An analyst studies the output of message batches and pulls down stored files from Claude Models on Google Cloud (Anthropic managed), but never calls a model. All of that work uses `get` and `list` permissions on workspace resources, which are the read-only ones. The predefined IAM role made of exactly those permissions is Claude Viewer, `roles/claude.viewer`. If the analyst later needs to count tokens or send a message, this role won't authorize it.